A verification skill in Claude Code, which is a packaged procedure for checking Claude's finished work, starts by itself. When Claude completes a change such as a refactor and that change matches the skill's description, the skill fires. The description serves as the trigger. From that point the skill goes through an identical sequence of steps on every run, and the user does not have to request any of them.